A Claude Code conversation can grow larger than the model's context window, and you may want to know by how much. The answer appears as a first-line warning such as `Context exceeds the 200k-token limit by 94k tokens — run /compact or /clear to continue.`, which you get by running the `/context` command. Anyone on a release older than v2.1.216 saw only a usage figure over 100%, with nothing saying what it meant or how to recover.